**Don't print $0 when no session cost arrives**

A status line program for Claude Desktop on third-party (3P), which prints one line of text above the message box, sometimes gets input with no cost figure. Printing $0 is the wrong response. The app may have failed to read its usage ledger, which is the local record of cost estimates. The session may have nothing priced so far, because its first turn isn't recorded yet or every model it used has no price. Or the `inferenceModelPricingEnabled` key may be off. In each situation, the `cost` field is absent from the JSON input.